The security team at a chain of veterinary clinics searches all its system events in one log tool, and Claude is the only service missing from it. They ask a developer to pipe Claude events in and, later, to let them fetch or remove a particular chat.

That work belongs to the Compliance API, which security, legal and compliance teams use to audit Claude activity, retrieve or delete content, and feed events into downstream tooling. How much of the request is possible depends on the kind of customer. The Activity Feed, the organization's record of events, is open to both Claude Enterprise and Claude Console customers, so the log pipeline works either way.

The content endpoints are narrower. Chats, files, projects, project attachments and sessions are served for Claude Enterprise data only, so the second half of the request applies only if the clinics are on Claude Enterprise.